Dynamic workflows are a Claude Code feature that Anthropic introduced on May 28, 2026. The announcement described their aim as helping Claude take on the most challenging tasks end-to-end. An update later placed at the top of the same post, "Introducing dynamic workflows in Claude Code", stated that the feature had become generally available.